**Q: I set `max_tokens` and `timeout` on a call, with `BetaAutoResumeMiddleware` enabled in the Anthropic Python SDK. Those cap the entire answer, right? And if a continuation fails, what does my code see?**

They don't cap the entire answer. `BetaAutoResumeMiddleware` finishes a turn that stopped early by sending further requests, and `max_tokens` and `timeout` apply to each request, not to the whole turn. A turn that is resumed several times can therefore produce more tokens than `max_tokens` and take longer than `timeout`. To bound the number of continuations, use the middleware's `max_resumes` argument, the most times to resume one turn.

As for failures, if a request that resumes the turn fails, your call raises that request's error. Put your exception handling around the original call.